Measuring how well an AI handles a complex creative task is easier when the task is divided into parts and each stage gets its own sub-evaluation. That is the approach a Tel Aviv playable-ad company took when it brought Claude into production, investing significant effort in evaluation systems built this way. Anthropic's case study attributes the method to Sett.